**Q: I keep seeing "orchestrator-workers" mentioned in connection with Claude. What is it, in plain terms?**

It is a workflow pattern in which one language model call plans the work and other calls carry it out. Anthropic describes it in a Claude Cookbook recipe published on December 19, 2024. A central LLM, called the orchestrator, analyzes each task it receives and decides dynamically which subtasks would be most valuable for that particular task. It delegates those subtasks to specialized worker LLMs, each of which handles its own piece, and the combined results of the workers are synthesized. The orchestrator does this analysis for every task, so the breakdown follows the request and is not fixed in your code. The recipe's example is written in Python.